# Proposal review: three corrections to an inventory agent plan

A draft architecture for a warehouse inventory agent came in for review. It relies on adaptive thinking, Claude's per-request decision about whether to reason and for how long. Three statements needed fixing, and one was confirmed.

**Draft: "We will use Claude Sonnet 5.6 on Amazon Bedrock."**
Amazon Bedrock, which is a different listing from bedrock-runtime, does not show Sonnet 5.6 for adaptive thinking. Its Sonnet choices are 5.5 and 5. The rest of its list is Claude Haiku 5.5, Claude Opus 4.7, 4.8, 5 and 5.5, Claude Fable 5 and 5.1, and Claude Mythos 5 and 5.1, all through the Messages API. Sonnet 4.6, Opus 4.6, Opus 5.6, Fable 5.2 and Mythos 5.2 are missing too.

**Draft: "Phase two moves to Managed Agents on the same platform, with thinking switched off."**
Managed Agents keeps adaptive thinking on at all times. The platforms that list it there are Claude Platform on AWS, the Claude API, and Claude Models on Google Cloud (Anthropic managed). On each, the Managed Agents models mirror that platform's Messages API models.

**Draft: "We force the stock lookup with `tool_choice`, and Claude reasons about which item to look up first."**
A forced call comes with no thinking. The call is the opening item in the response, whatever the adaptive setting. Forced tool use is also rejected by some models, so verify the chosen one.

**Draft: "The feature is eligible for zero data retention and HIPAA readiness."**
This is accurate, with two additions: zero data retention carries restrictions for Covered Models, and adaptive thinking exists on select models only.